After writing three tools for a reminder bot (`get_current_datetime`, `add_duration_to_datetime` and `set_reminder`), Mateo knows the routine. Each one needed a JSON schema telling Claude about the tool, plus a function doing the work. Now he wants Claude to edit notes stored as files, and he has started drafting yet another schema for reading and writing them.

He can drop that draft and use Claude's Text Editor Tool. A custom tool makes the developer write both halves, the schema and the function. With the Text Editor Tool, Claude already has the schema and knows how to request file operations. Mateo writes only the second half: functions that handle Claude's requests to view, edit or create files. Those functions are still required, because the implementation is not built into Claude. He picks `text_editor_20250728` for Claude 4 and later models, or `text_editor_20250124` for earlier ones.